**Q: `read_console` came back empty in my Claude Messages API browser session, so that tab had no activity at all, right?**

Not necessarily. The `read_console` tool returns console output, meaning log entries, errors and warnings, with one line per entry. What it returns is limited in time: it covers output accumulated since the driver attached to the tab and since the last read.

For a tab that predates the attach, an empty result does not mean there was no traffic. It is also worth checking which tab was read. The input type, `BrowserReadConsoleInput`, has an optional `tab_id` (a string or null), and the read defaults to the active tab when that field is omitted.